**I came back to my Claude Code session after a break and saw a notice about an "idle compaction". I'd rather it didn't do that. Is there a switch?**

There is, as of Claude Code 2.1.302 (October 16, 2026). That release added an `Idle compaction` row to `/config`. Run `/config`, find that row and turn idle compaction off. The same row turns it back on if you change your mind later.

Version 2.1.302 also updated the notices shown after an idle compaction so that they say how to turn it off. If your notice doesn't mention this and `/config` has no such row, check your installed version with `claude --version`.